**Hi all, first week with Claude. My cooking app has short food-history essays, some cookbook PDFs, and ingredient lists. I've seen there are different "document types" for citations and I have no idea which to pick.**

Your three kinds of material line up with the three types that Claude API citations support. Citations are references in Claude's answer that point back to the supporting passage in your document.

The essays are prose, so send them as plain text, the type for simple text documents. The cookbooks go in as PDF documents, provided the files contain text; a scan with no extractable text can't be cited. The ingredient lists fit custom content, where you supply the text blocks yourself and the API does no further chunking. Custom content is also the pick for transcripts, special formatting, or whenever you want more granular citations.